**`transcripts_storage` in an Admin API bucket change**

`transcripts_storage` is a workspace storage field that needs attention when you use the Admin API to change a customer-owned Amazon S3 bucket for Enterprise Frontier Safeguards (EFS, in beta). The procedure is to register the new bucket, activate it, and then send the workspace's attach request with the new bucket's ID. If `transcripts_storage` names the old bucket, set it to the new bucket's ID within that same attach request.